**`client.beta.environments.delete` and `client.beta.environments.archive`** are separate beta methods in the Anthropic TypeScript SDK. `delete` calls DELETE /v1/environments/{environment_id} and returns `BetaEnvironmentDeleteResponse`. `archive` calls POST /v1/environments/{environment_id}/archive and returns a `BetaEnvironment`. Their signatures match, with the environment ID first and a parameters object second, so the differences lie in verb, path and return type.

```ts
client.beta.environments.delete(environmentID, { ...params })  // -> BetaEnvironmentDeleteResponse
client.beta.environments.archive(environmentID, { ...params }) // -> BetaEnvironment
```